For people outside the original build team to run and modify an enterprise agent, someone must keep four things up to date: its runbooks, its eval suite, its prompts, and its rollback procedure. Anthropic's forward deployed engineers assign that job to a named owner, whom they recommend choosing before go-live. The role usually falls to the use case's tech lead together with the SME (subject matter expert) lead. The recommendation appears in step 13 of Anthropic's agent playbook, titled Maintain the agent.